Fitting a prompt to a target length is easier with a token estimate in hand before the request goes to Claude. On Amazon Bedrock (bedrock-runtime), a developer can obtain one only when the model is Claude Opus 4.5, Claude Opus 4.6, Claude Haiku 4.5 or Claude Sonnet 4.6. For those four, the Messages API input is measured by an API that belongs to Amazon Bedrock, named `CountTokens`.